Take an eval case in which a Claude app reads a PDF and answers by writing a web page. A runner following the claude-api skill's format records those two files in different places. The PDF went into the app, so it belongs to the case as a whole and is listed on the case's `results.jsonl` row. The web page came out of one assistant message, so it is listed on that turn in the trace file. In both locations the field is an array named `attachments`.